`CMA_MAIL__PASSWORD` in `.env` is how a Docker Compose deployment of self-hosted Claude Managed Agents receives its SMTP password. Wrap the value in single quotes:

```text
CMA_MAIL__PASSWORD='your-password'
```

Any single quote that is part of the password is written as `\'`. Two placements of a backslash are not allowed: as the final character of the password, and immediately before a single quote.